**Code review: credentials and headers for a nightly Claude API ticket-tagging job**

The pull request adds an unattended job that the whole support team relies on. It authenticates with the author's personal Developer API key, scoped to the organization, and sends requests like this:

```http
POST /v1/messages
Authorization: Bearer YOUR_API_KEY
anthropic-version: 2026-10-21
content-type: application/json
```

**Comment 1: the workspace is missing.** A key with organization scope works in several workspaces, so every Claude API request has to identify one. Add the header:

```http
anthropic-workspace-id: YOUR_WORKSPACE_ID
```

Alternatively, scope the key to a single workspace. It then works only there, and it also stops working if its owner loses access to that workspace or the workspace is archived.

**Comment 2: the key type doesn't match the workload.** Personal keys are for tools that only you run. A shared or unattended job that needs a key should use a service account key, so a teammate's departure doesn't break it. That key acts as the service account, works in one workspace or wherever the service account's role allows API use, and stops working when the service account is archived.

**Author's reply.** "I tried to create one and couldn't."

**Reviewer's answer.** That's expected. As an organization developer you can create an organization-scoped personal key, as admins can, but service account keys are reserved for organization admins. When the Claude Console says you lack permission, or **Create key** is absent or disabled, go to an organization admin. They can change your role, adjust the key creation settings, or create the service account key for this job themselves.